**Q: About to give my Claude API agent (Python) a second tool. Besides extending the `tools` array, does anything else have to change?**

Yes, the loop has to change too. A `tool_use` block is the part of a response in which Claude requests a tool call. With more than one tool available, a model such as `claude-opus-5-6` may have several independent calls to make, and it might put all of them in one response as separate `tool_use` blocks. A line like this picks up only the first of them:

```python
tool_use = next(block for block in response.content if block.type == "tool_use")
```

That isn't enough once several blocks can arrive. Walk the whole `response.content` list and handle every block whose type is `tool_use`:

```python
for block in response.content:
    if block.type == "tool_use":
        result = run_tool(block.name, block.input)
```

Here `run_tool` is your own function that executes the named tool.